`/privacy-legal:dpa-review [file]`, a command in the Claude for Legal `privacy-legal` plugin, reviews a data processing agreement (DPA) term by term against the team's playbook. The review is bi-directional, covering both processor and controller positions, and the command auto-detects which direction applies. Its output includes proposed redlines and a policy consistency check.

```
/privacy-legal:dpa-review customer-dpa.pdf
```